**"Add data" mode of the internal-investigation skill (claude-for-legal)**

"Add data" is Mode 2 of the internal-investigation skill in the employment-legal plugin of Anthropic's claude-for-legal GitHub repository. Three things trigger it: the command `/employment-legal:investigation-add`, the phrase "add to the [matter] investigation", or the attorney pasting documents or interview notes. When several investigation folders exist, it asks which matter the data belongs to; with only one folder, it proceeds. If context does not make the data type clear, it asks whether the material is interview notes (and whose interview), a document batch, attorney notes or observations, or an Upjohn warning confirmation.